**OpenTelemetry export: two places that produce spans**

OpenTelemetry export lets you trace Messages API requests and Claude Managed Agents sessions in your observability platform. It launched in beta on October 14, 2026. Spans, the records that make up a trace, come from two sides. The Claude SDK emits them in Python, TypeScript, C#, Go, Java, PHP, and Ruby. The API provides them once you add an OpenTelemetry destination in the Claude Console.